**Question:** Changing a single setting on an `ant` profile (Claude Platform CLI): is it `key=value`, a flag per setting, or a JSON blob?

**Answer:** None of those. `ant profile set` takes the key and the value as two plain arguments, and each run edits one key of the profile. Add `--profile` to say which profile to edit:

```bash
ant profile set workspace_id wrkspc_01... --profile other-ws
```

In that line, `workspace_id` is the key, `wrkspc_01...` stands for your workspace ID, and `other-ws` is the profile. Without a named profile, a command uses the active one, which is `default` until you make another active. For this particular key there's a follow-up: the already issued token isn't rebound, so run `ant auth login` again under that profile to get a token for the new workspace.